**How do I send Claude Code traffic for Claude Platform on AWS through our company proxy?**

*Our network team runs an LLM gateway. Does it need special support for Claude Code, and where do I enter its address?*

Put the proxy's or gateway's address in `ANTHROPIC_AWS_BASE_URL`, next to the two variables that select Claude Platform on AWS and identify your workspace:

```bash
export CLAUDE_CODE_USE_ANTHROPIC_AWS=1
export ANTHROPIC_AWS_WORKSPACE_ID=wrkspc_01ABCDEFGHIJKLMN
export ANTHROPIC_AWS_BASE_URL=https://anthropic-proxy.example.com
```

Claude Code then directs its requests to that URL, carrying the workspace and authentication headers it would normally send. Any gateway will do, provided it passes those headers along unchanged. To check the result, run `/status`, which lists the `Claude Platform on AWS base URL` when an override is set.